OpenTelemetry export, which an organization configures for Claude Code in the Enterprise Admin Console, remains within the developer's reach on their own computer. The developer can stop it, for example by setting a very short export timeout. They can also change the identity that the export sends to the organization's collector. Neither action calls for administrator access.